Henrik administers developer tools at a logistics company and wants engineers to find the company's Claude Code plugins already installed. His home-made approach was to enable the plugins in the `.claude/settings.json` of every repository. Engineers soon reported the line `Plugin "<name>" is on in project settings but isn't installed here` in the **Errors** tab of `/plugin`.

Project settings can't do this job. A repository's settings can enable a plugin for everyone who opens it, but they don't install it. For a plugin from an external source, such as a GitHub repository or an npm package, Claude Code waits for each person to install it.

An organization that pre-installs plugins for its users does so through Claude Code's managed settings instead, so Henrik should move the rollout there. Until he does, each engineer can clear the error by running `claude plugin install <name>@<marketplace> --scope project` and then `/reload-plugins`.